**`BetaComputerLeftClickInput` fields (Python and TypeScript)**

`BetaComputerLeftClickInput` is what the `left_click` method receives in a driver for the beta computer toolset, `BetaAbstractComputerToolset20260801`, in Anthropic's Python and TypeScript SDKs. `input.coordinate` holds `[x, y]`. It can also be empty, which is `None` in Python and null or undefined in TypeScript, and then the click lands wherever the cursor already is. `input.text` names a modifier key to hold during the click, such as `"shift"`.

```python
def left_click(
    self, context: BetaToolsetCallContext, input: BetaComputerLeftClickInput
) -> None:
    self.display.click(input.coordinate, input.text)
```

The `display` object is your own wrapper around the desktop, so it has to handle the empty coordinate.